**Briefing: AI-researched trading signals at Man Group**

**Subject.** "Building signals that trade themselves" is a session from Code with Claude London in which Tushara Fernando discusses work done with Claude Code at Man Group, a regulated investment firm.

**Terms.** A trading signal is an indicator used to decide when to buy or sell. Backtesting means checking how a signal would have performed on historical data. Quants are quantitative specialists who research and build such signals.

**Headline claim.** The session description states that Man Group had trading signals in production that were researched, backtested and proposed by AI. Those signals were running real capital at the time the description was written.

**What enabled it.** Fernando's account of what made this possible inside a regulated firm names two components:

- a governed skills framework
- a core data layer

These two pieces taught Claude Code how Man Group's quants have worked for decades.

**Scale.** By the session description's count, the framework and data layer had been scaled across ~750 developers and quants and 100+ skills. The first figure is approximate and combines the two groups of staff, while the second is a lower bound on the number of skills.

**Availability.** The session's page on claude.com offers a recording to watch.